**Q: We use application inference profiles in Bedrock. I figure I can paste the profile's ARN into the `model` input of the Claude Security action and be done. Will that work?**

It won't: the Claude Security plugin's GitHub Action refuses an ARN given in `model` alone. Application inference profiles on Amazon Bedrock take three edits instead. Add each profile's ARN to the IAM policy on the job's role. Put each ARN in the input line for its model, replacing the model name in `default_sonnet_model` or `default_opus_model`. Finally, set `model` to the Opus alias:

```yaml
          model: opus
```